**Q: Our screen only shows a patient's name and birth date, and the full FHIR resources are far more than we need. Is there some way to ask the search for less?**

Two search modifiers, meaning extra parameters on the search URL, cover this in the pagination reference of the fhir-developer skill from Anthropic's Claude for Healthcare plugin. `_elements` returns only the fields that you specify, and its example matches your case:

```
_elements=name,birthDate
```

`_summary` returns a summary view instead of a field list that you choose:

```
_summary=true
```

Since you know exactly which two fields you want, `_elements` is the one that lets you name them.